**Choosing a process and thread limit for runner sessions**

Picking a process and thread limit for Claude Code self-hosted runners, a Team and Enterprise public beta, is a tradeoff: more headroom accommodates heavier builds, while less halts a fork bomb earlier. The limit must sit above a computed total, which is one session's measured peak times the sessions sharing the limit, plus the peak of any other sharer, like a second container in the Pod. A 300 peak across four sessions needs 1,200. The session count is the runner's `--capacity` for one Pod, container, or unit, or the summed `--capacity` values when multiple runners fall under one limit.